When an agent needs the model in self-hosted Claude Managed Agents, the server is the component that calls the inference provider, which is the Claude API by default. Applications call your server, and workers poll it for tool work, so you can deploy both without the secret that the provider accepts. That secret is held by the server to authenticate its model calls, and it is called the inference credential.